Usage tags (beta) in Claude Desktop on 3P follow a version-dependent rule for a Code session running in a folder that belongs to two projects. In Claude Desktop 20.12914.0 or later, the session gets the tags of the project whose folder is nearest. If both projects have the same folder, it gets neither project's tags. Earlier versions give the session neither project's tags whenever the folder belongs to two projects.